**100K tokens and 3 tool uses**

The defaults of 100K tokens and 3 tool uses belong to tool-result clearing on the Claude API. The first is the value of `trigger`, the threshold at which the server clears old tool results, and the second is the value of `keep`. A developer tuning the behavior further has three other settings: `clear_at_least`, `exclude_tools` and `clear_tool_inputs`. All five configure `clear_tool_uses_20250919`, which is used with the beta header `context-management-2025-06-27`.